**Logging failures from Managed Agents by category**

A log line that records only the outer `type` of a failed response shows the word `"error"` and little else. Claude Managed Agents (beta) follows the standard Anthropic API error format, which pairs an HTTP status code with a body like this one:

```json
{"type": "error", "error": {"type": "invalid_request_error", "message": "..."}, "request_id": "req_..."}
```

To group failures by category, look one level down, inside the `error` object. The value that separates kinds such as `invalid_request_error`, `not_found_error` and `rate_limit_error` is the inner `error.type`.